**Support reply: "My fallback credit was smaller than I expected"**

Thanks for sending the request details. You retried two refusals from Claude Opus 5.5 on Claude Opus 4.8 using fallback credit, the Claude Platform beta enabled by `fallback-credit-2026-07-01`. Here is how each result came about.

Fallback credit is free to use and does one thing. It takes the tokens that your refused request read from cache and charges them, on the retry, at the fallback model's cache read price in place of its write price.

**Your first retry.** The refused request had read 100,000 tokens from cache, and Claude Opus 4.8 counted the prompt the same way. With the token, those were cache reads at $0.50 per million, totaling $0.05. Had there been no token, they would have been 5-minute cache writes at $6.25 per million, totaling $0.625. The saving of $0.575 (USD) is the full credit. Another fallback model would give a different result, because cache read prices aren't the same across models.

You expected the original attempt to be reimbursed as well. The credit doesn't refund the refusal, nor the server tools that ran ahead of it. Refusals and fallback pricing explains which refusals are billed.

**Your second retry.** The token was redeemed, yet the credit came to zero. That is a legitimate outcome: Claude Opus 4.8 already held the prompt in its cache, which is one situation where the amount is zero.

For future estimates, measure the prompt as the fallback model counts it, and treat the refused request's cache reads as a ceiling that the credit can't pass.